An organization with an Anthropic commitment may be able to apply part of it to a social engineering defense purchase, provided the organization is eligible. The purchase runs through Claude Marketplace, and a portion of the commitment can go toward it. One product available on these terms is Doppel, the Claude-powered platform for defending people, AI agents, and brands from multi-channel phishing, impersonation, and fraud.